**Signing-key rotation leaves existing checkpoints usable**

A planned signing-key rotation for the Access Transparency transparency log (beta) is announced, along with its switch date, in the published key fingerprints at least 30 days ahead. Checkpoints you already hold survive it. A saved checkpoint is still a valid starting point, because the append-only proof from it to a newer one does not depend on which key signed it. An archived checkpoint continues to verify, since earlier keys remain in the verifier key set.